**The name I want is taken, and I don't remember creating that plugin. What should I check before doing anything?**

Find out whose plugin it is. A 409 `plugin_name_taken` from the Claude Enterprise Plugins API puts the holder of the name in `details.plugin_id`, and someone else might have made it. Fetch it and read `created_by`, which is `null` when no creator is recorded:

```
GET /v1/organizations/plugins/{plugin_id}
```

If it's the plugin you meant to update, upload to it with `POST /v1/organizations/plugins/{plugin_id}/versions`. If it's a different plugin that happens to share the name, leave it alone and upload yours under another name. Do the same when the error carries no `plugin_id` at all.